**I saw Opus crater at `low` effort, so I never lower effort on Fable either. Am I being too cautious?**

On Anthropic's internal defect-search benchmark, yes. That test plants 130 defects in about 22 million tokens of Python and scores mean F1 over ten runs on Claude Managed Agents. Claude Opus 5.5 alone fell from 0.850 at `high` to 0.489 at `low`, but the Claude Fable models lost far less.

Claude Fable 5.1 alone scored 0.847 at `high` ($716 USD per run), 0.839 at `medium` ($603 USD), and 0.829 at `low` ($527 USD). Claude Fable 5.2 alone, run November 3 to 4, 2026, before its release, gave up 4.3 points going from `high` to `low` and cost 37% less.